Marisol has spent the afternoon refactoring a payroll script with Claude Code, and the conversation has grown long. When the session tries to shrink it, Claude Code prints `Could not compact`. Her instinct is to quit and start over.

The message itself tells her what to do. Compaction is the step that shortens a Claude Code conversation so that work can continue, and when it fails, the notice may name a command. If it does, Marisol runs that command. If the notice names no command, she fixes any error it shows and then runs:

```
/compact
```

The order matters in the second case: the error comes first and `/compact` second. These steps are the same in the CLI, the Desktop app and cloud sessions, since all three wrap the same Claude Code CLI.